"Concierge mobile sessions" is the first of the iOS scenarios in the video-sdk skill of the Zoom plugin, a partner-built Claude plugin in Anthropic's knowledge-work-plugins repository. The scenario describes branded iOS consultation rooms that have role-based controls. It also calls for a tight user experience around two moments: reconnecting to a session and transitions between networks.